A network engineer, Yuki, is reviewing the boot script for machines that run Claude Managed Agents sandboxes. Two drop rules look redundant to her, and she fears they will break health checks.

```sh
for tables in iptables ip6tables; do
  $tables -w -t mangle -I PREROUTING 1 -i eni+ -m addrtype --dst-type LOCAL -m conntrack --ctstate NEW -j DROP
  $tables -w -I INPUT 1 -i eni+ -m conntrack --ctstate NEW -j DROP
done
```

Each rule catches a different case on sandbox nodes whose boot the operator controls, where `eni+` is the AWS VPC CNI's pod interface prefix. The mangle `PREROUTING` rule drops every connection a pod opens to an address its node holds, which includes the node ports of NodePort and LoadBalancer Services. The `INPUT` rule drops every connection that ends at the node once kube-proxy has rewritten its destination. Health checks are safe, because neither rule touches the node's own probes of its pods.